While debugging with a console span exporter, a developer may want some Claude calls left out of the printed OpenTelemetry output. The Anthropic TypeScript SDK handles this with a second client that has tracing off, used for those calls, while the ordinary client handles the rest. Such a client is made by giving the constructor's `openTelemetry` option the value `false`.

```typescript
const client = new Anthropic();
const quietClient = new Anthropic({ openTelemetry: false });

await quietClient.messages.create({
  model: "claude-opus-5-6",
  max_tokens: 1024,
  messages: [{ role: "user", content: "Hello, Claude" }],
});
```